**Evals after launch for Claude applications**

An eval, a set of test cases used to score a Claude application's answers, still has a job once the application is live. It runs in two places: on every prompt edit before that edit ships, and on live traffic afterward. The first run exists because a team keeps editing its prompt, and an edit can break answers that used to be right. The second exists because real inputs keep changing until they no longer resemble the inputs that were tested.